**Q: Can I paste the code samples from SEP-1686 into my MCP server?**

Treat them as illustrations. The code examples in SEP-1686, the Model Context Protocol (MCP) proposal for tasks created on 2025-10-20, are pseudocode written against the v1 SDKs. They are also non-normative, which means they do not define what an implementation is required to do.

The proposal itself is a historical record of the experimental tasks feature in the `2025-11-25` specification, and protocol changes made after it was finalized are not reflected in it. Read the samples to understand the idea of querying a task's state and results by task ID, then take the actual requirements from the current MCP specification and its changelog.